Tomás leads a design team and asks his administrator a simple question: can everyone at the company see the Claude project his team works in, or only the people who were invited?

The administrator can look at `is_private` in the project details returned by the Claude Compliance API:

```
GET /v1/compliance/apps/projects/{project_id}
```

If `is_private` is false, the project is visible to all organization members. If it is true, the project is accessible only to its creator and specified collaborators.

One case has a fixed answer. A project whose `is_coordinated` field is true, meaning its conversations are remote sessions instead of chats, always has `is_private` set to true. For such a project the administrator can tell Tomás that access is limited to the creator and specified collaborators.